**Self-test: confirming tool calls in a Claude Managed Agents session with Go**

These questions cover the Anthropic Go SDK's `client.Beta.Sessions.Events` API. In each answer, `current` is the event returned by `stream.Current()` inside the streaming loop.

**1. Which check reveals that a tool call is paused for your decision?**
Compare the event's permission field: `current.EvaluatedPermission == anthropic.BetaManagedAgentsAgentEvaluatedPermissionAsk`.

**2. When does such a pause occur?**
It occurs under `always_ask`, and under `auto` when no determination was reached.

**3. What goes into `ToolUseID` in the answer?**
It takes `current.ID`, the ID of the same streamed event that carried the `ask` permission. The answer is sent as an event:

```go
_, err := client.Beta.Sessions.Events.Send(ctx, session.ID, anthropic.BetaSessionEventSendParams{
    Events: []anthropic.BetaManagedAgentsEventParamsUnion{{
        OfUserToolConfirmation: &anthropic.BetaManagedAgentsUserToolConfirmationEventParams{
            ToolUseID: current.ID,
            Result:    result,
        },
    }},
})
```

**4. Which values can `result` hold, and which comes first?**
The two constants are `anthropic.BetaManagedAgentsUserToolConfirmationEventParamsResultAllow` and `anthropic.BetaManagedAgentsUserToolConfirmationEventParamsResultDeny`. The variable starts as Deny. It becomes Allow only if `approve(current)` returns true.

**5. Does the SDK supply `approve`?**
No. You write `approve(e anthropic.BetaManagedAgentsStreamSessionEventsUnion) bool` yourself. It may ask a person or apply your own rule, and it should deny when nobody is attending the run.

**6. An `anthropic.BetaManagedAgentsSessionStatusIdleEvent` arrives with `event.StopReason.Type` equal to `requires_action`. Should the loop end?**
It should not. That stop reason means the session is waiting on your code, so the loop continues to stream. An idle event ends the loop only when its stop reason is something else.